# A failed compaction keeps the conversation

Users of Claude Desktop on third-party (3P) with an LLM gateway keep their conversation when an attempt to shorten it by summarizing fails. Fix whatever broke the summary request, and compaction is tried again as soon as the user sends another message in that session. Code sessions also attempt recovery on their own ahead of showing `Your context window is full`: they make at most two runs of `/compact`, and one success lets Claude carry on unprompted.